**Switching from a named fallback model to `"default"` may need a header change**

A raw HTTP integration that lists its refusal fallback model in an array can run on the June beta value, `server-side-fallback-2026-06-01`. If it changes to the scalar setting, the June value is no longer enough, and the Claude API requires the July one, which also serves the array form:

```
anthropic-beta: server-side-fallback-2026-07-01
```

```json
"fallbacks": "default"
```

Guessing at a different date fails: a 400 is the response to every `server-side-fallback-*` value besides these two.